**Q: I opened a chat with Claude support, but our IT admin knows the technical details much better than I do. How can I get her into the conversation?**

Add her by email. A conversation started in the Claude support messenger includes only the person who started it. However, every support reply is also emailed to the address on your Claude account, and that email thread is the same conversation as the chat.

Reply to the conversation from the email thread and cc your IT admin. Her replies then join the same conversation. The method works for any colleague you need to bring in, such as the user who is affected by the problem.